**Three requests on one engineer's desk**

Jonas supports Claude tooling in PHP and has three tickets. The on-call team wants traces to show what kind of refusal occurred. An administrator wants his script to cover whether a Project label is allowed on chats and sessions. Finance wants to see which budget raises went through without a person approving them.

Version 1.21.0 of the Anthropic PHP SDK (2026-12-14) added something for each:

- The client's OpenTelemetry spans, the units of work in a trace, gained the refusal category.
- Project tag keys gained `allow_on_chats_and_sessions`.
- The API support began reporting automatic approvals of spend-limit increases.

Jonas upgrades to 1.21.0 or later. He points the on-call team to the refusal category on the spans, adds `allow_on_chats_and_sessions` to the tag key script, and includes the automatic approvals in the finance export.